A high-school teacher generating worksheets by script wonders which options exist for wavy underlines, dotted boxes and questions numbered with Roman numerals. The quick reference in the `docx-js.md` tutorial, part of the resume-generator demo in anthropics/claude-agent-sdk-demos, lists these constants for the `docx` JavaScript library. Underlines are `SINGLE`, `DOUBLE`, `WAVY` and `DASH`. Borders are `SINGLE`, `DOUBLE`, `DASHED` and `DOTTED`. Numbering formats are `DECIMAL` (1,2,3), `UPPER_ROMAN` (I,II,III) and `LOWER_LETTER` (a,b,c).

The tutorial's examples show where such constants go:

```javascript
new TextRun({ text: "Underlined", underline: { type: UnderlineType.DOUBLE, color: "FF0000" } })
const tableBorder = { style: BorderStyle.SINGLE, size: 1, color: "CCCCCC" };
```

Note the spelling difference: underlines use `DASH` while borders use `DASHED`. For her worksheets, the teacher picks `WAVY`, `DOTTED` and `UPPER_ROMAN`.